**When I route a conversation to a different Claude model, that's a clean moment to rebuild my system prompt and tools, right?**

No, a model switch is not a boundary for preserved thinking. The Claude API's prefix check verifies that the conversation before a replayed `thinking` block is unchanged. Only three declared boundaries let you re-render `system` and `tools`:

- a new conversation
- a reset the user invokes
- a request after compaction that sends no thinking blocks

If you re-render at a switch and the new text persists into later requests on the model that produced the blocks, that is a prefix break. A fixed prompt per model can be one too, when one model that runs the check reads blocks from another that runs it. In that case, send both models the same `system` and `tools`.